**Q: We need to convert a huge `src/` directory from JavaScript to TypeScript. Does Claude Code have something built for a job this size?**

Use `/batch`, the Claude Code command for large migrations:

```
> /batch migrate src/ from JavaScript to TypeScript
```

It begins by interviewing you about the migration. Then it fans the work out to as many worktree agents (agents running in isolated worktrees) as the job needs, which can be dozens, hundreds or more. Every agent works in isolation, tests its own changes and creates a PR independently, so the migration arrives as separate pull requests from the individual agents.